**We archived a workspace last month, and now my script that lists its service accounts gets a 400. It worked fine before. How do I check who was in there?**

That 400 is expected. The Claude API's List Service Account Workspace Members endpoint, `GET /v1/organizations/workspaces/{workspace_id}/service_accounts`, returns 400 whenever the workspace is archived.

To audit memberships of an archived workspace, approach it from the service account's side:

```
GET /service_accounts/{id}/workspaces
```

That request takes a service account's ID rather than the workspace's ID. Your script can keep using the workspace-level listing for workspaces that are not archived, with an `org:admin` OAuth access token, and switch to the per-account request for the archived one.